Changing an allowed domain, a credential's allowed websites, or the environment's network access setting has no effect on the git operations or GitHub API requests that Claude makes from a Slack channel in Claude Tag. In an Anthropic-hosted environment, that traffic skips those controls and takes its own route, where the GitHub credential stays out of the sandbox and restrictions on pushes and GraphQL apply. The route is the dedicated GitHub proxy.